Yoga instructors using Tomás's Windows app want to see their own camera once they enter a class, so they can check their framing.

The Zoom plugin's Video SDK example for Windows handles this in `VideoCanvasManager::SubscribeToSelf()`, which it calls from the `onSessionJoin` callback. The method finds the local user through `m_sdk->getSessionInfo()` and then `session->getMyself()`, and returns early if either pointer is null. A self video window is created only when none exists yet, so a repeated call reuses the same window.

```cpp
IZoomVideoSDKSession* session = m_sdk->getSessionInfo();
if (!session) return;

IZoomVideoSDKUser* myself = session->getMyself();
if (!myself) return;

if (!m_selfVideoWindow) {
    m_selfVideoWindow = CreateVideoWindow();
}
m_selfCanvas = myself->GetVideoCanvas();
```

Next, the canvas (the object through which the SDK renders a user's video) is subscribed to `m_selfVideoWindow` with `subscribeWithView`. The method ends by calling `UpdateLayout()` to position the windows.